A developmental biologist has rough guesses of the cell type at each location in an embryo section and wants a model that learns from the tissue data itself. He looked for such a class among the main models of the library and did not find it.

The method is resolVI, described in the scvi-tools skill of Anthropic's bio-research plugin. It is semi-supervised: it learns cell type assignments and spatially-aware representations directly from spatial data, and it can optionally use initial cell type predictions, for example ones obtained from a reference. He missed it because resolVI lives in `scvi.external`, not in `scvi.model`, where DestVI and CondSCVI are found. The class is `scvi.external.RESOLVI`. After `scvi.external.RESOLVI.setup_anndata` has registered his AnnData object and its labels, he creates the model this way:

```python
model = scvi.external.RESOLVI(adata, semisupervised=True)
```